Testing browser compatibility, media permissions, audio or video diagnostics and network readiness before users join is preflight work. Once a request has been routed to such a workflow, the Zoom plugin in Anthropic's knowledge-work-plugins repository has a reference skill intended for it, which carries the setting `user-invocable: false`. That skill is probe-sdk, and it describes itself this way:

```yaml
description: "Reference skill for Zoom Probe SDK. Use after routing to a preflight workflow when testing browser compatibility, media permissions, audio or video diagnostics, and network readiness before users join."
```